If you run self-hosted Claude Managed Agents and want another model to take over when a safety classifier refuses a request, your server is able to ask for that model on your behalf. The second model is called a fallback model, and the capability goes by the name Model fallback. The condition to remember is the self-hosted setup.